Dana sells software to regional hospitals and has five or six calls a day. Before each one she spends ten minutes digging through old emails and shared documents to remember where things stood, and on Friday afternoon she pieces together the week from memory.

A direct message (DM) with Claude Tag fits this job. In a DM, Claude reads Dana's own calendar, email and documents, which gives it the material to brief her before each meeting and to draft her recap on Friday. She sets this up as a routine, meaning she tells Claude once in the DM when to post and what to include. Claude then posts a prep note each morning for that day's meetings and drafts the recap as a note she can forward. DMs use a Claude account of her own in the organization, and an Owner can turn them off for everyone.